A QA engineer, Hana, sends a vote on a search result from a test script and gets back nothing at all. On another test system, the same request returns a small JSON object. She can't tell whether either vote went through.

Both outcomes can be successes. The Glean API reference in the enterprise-search skill (Anthropic's claude-tag-plugins repository) says a successful call to `/rest/api/v1/feedback` returns `200` with an empty body on real Glean, or `{"status": "ok", "recorded": N}` on Glean-compatible backends. Either way, a 2xx status means the feedback was recorded.

Since the body differs, the skill's example discards it and prints only the status code:

```bash
curl -sS "${GLEAN_BASE_URL}/rest/api/v1/feedback" \
  -H "Authorization: Bearer ${GLEAN_API_TOKEN}" \
  -H "Content-Type: application/json" \
  -d '{"event": "UPVOTE", "trackingTokens": ["token-from-search-result"]}' \
  -w '%{http_code}\n' -o /dev/null
```

Here `-o /dev/null` throws away the body and `-w '%{http_code}\n'` writes the status. Hana's test can check for a 2xx code.